`Claude stopped early: max_tokens` is a line that the program in Anthropic's Python async tool loop tutorial for the Claude Messages API can print in place of its test report. It appears when the response's `stop_reason` is `max_tokens`, at which point the loop ends. The fix is to raise the `max_tokens` argument of `client.messages.create` in the loop, which the tutorial sets to 1024, and run the program again. An exit with a 400 error is a different problem: look up its message among the documented async tool errors.